`claude mcp add`, `claude mcp add-json`, and `claude mcp remove` reported success before Claude Code v2.1.283 even when the change never reached `~/.claude.json`. On those versions, a success message didn't prove that the MCP server had been added or removed. From v2.1.283, a failed write produces an error stating that the server was not saved to, or was not removed from, the file.